`expirationSeconds` and `audience` are set on a `serviceAccountToken` source in a Kubernetes `projected` volume, and for Claude API Workload Identity Federation (WIF) they must be the lifetime and audience that the federation rule expects. The projection puts a fresh JWT at the mount path and rotates it before `expirationSeconds` runs out.

```yaml
volumes:
  - name: anthropic-token
    projected:
      sources:
        - serviceAccountToken:
            audience: https://api.anthropic.com
            expirationSeconds: 600
            path: token
```

The container mounts this volume with `readOnly: true`, for example at `/var/run/secrets/anthropic.com`.